The `home-services-setup` component is the part of the Zapier for Home Services plugin, listed in the Claude marketplace, that sets up Zapier for a business. It is aimed at plumbing, HVAC, roofing, electrical, cleaning or landscaping companies. Setup consists of connecting one of Jobber, Housecall Pro, ServiceTitan or JobNimbus, together with one lead source, meaning a place that new leads come from.